**Decision guide: which permissions does a Robin (Workplace) request need?**

Robin (Workplace) is a Claude marketplace integration for the Robin workplace platform. Robin's listing says that Claude, in this integration, acts as the signed-in user, staying within that user's Robin permissions and the organization's booking policies. The useful first question for any request is therefore what the signed-in person is allowed to do in Robin.

**Do you want a desk for yourself?** Ask Claude to book it. Afterwards the booking can be extended, shortened, moved or cancelled. The organization's booking policies still apply.

**Is the desk for a colleague?** This requires delegate permission. With it, you can book the desk through Claude on the colleague's behalf.

**Are you checking your own schedule?** Claude can show your upcoming desk bookings. It can also show patterns, such as your usual desk and the days you are normally in the office.

**Are you working out how a building's desks should be shared?** That is stack planning, which is for workplace teams with Robin's planning permissions. It shows how a building's desks divide across floors and departments, saves stack plans with alternative options, and compares proposed allocations against floor capacity. A visual stack-plan panel is included.

Two named conditions appear in these cases: delegate permission for booking on behalf of someone else, and planning permissions for stack planning.